**Plan snapshot and tax snapshot compared**

The pre-meeting template in Anthropic's Claude for Financial Advisors plugin places two data summaries under Planning Opportunities in the client review prep document. They come from different systems and are dated differently.

| | Plan snapshot | Tax snapshot |
|---|---|---|
| System | Planning platform | Estate platform |
| Dated by | The date the plan was last updated | A stated tax year |
| Contents | Net worth with assets and liabilities; probability of success as a percentage; goals, each with initial expense and starting year | Filing status, AGI (adjusted gross income), taxable income, federal tax, state tax, capital gains, dividends, deductions, brackets |
| Handling rule | Figures exactly as returned, never recomputed | Federal and state brackets as the platform returned them |

The plan snapshot has an explicit rule for a household with no plan on file. In that case the only figure shown is net worth. Probability of success and goals both stay in the document and read "not applicable — no plan on file". The template rules out two alternatives: writing 0%, and leaving those fields out.

The estate platform appears twice in Planning Opportunities. Besides supplying the tax snapshot, it is the named system for the checklist item on beneficiary and estate document review, which lists the documents uploaded in the period and counts tax returns among them. The planning platform, by contrast, is named only in the plan snapshot.

The plugin describes itself as educational and operational support for advisors, not investment, legal, or tax advice.